# Worked example: filtering Anthropic telemetry destinations by workspace

The public beta Anthropic Terraform provider (source address `anthropics/anthropic`) includes a data source, `anthropic_beta_telemetry_destinations`, whose read-only `items` list holds telemetry destinations, the endpoints that receive exported traces. This configuration asks which of them cover one workspace, with `wrkspc_...` standing in for a real workspace ID:

```hcl
data "anthropic_beta_telemetry_destinations" "for_workspace" {
  workspace_ids = ["wrkspc_..."]
}
```

`max_items` is unset here, so every matching item is fetched, just as with a value of 0. The third optional argument, `betas`, would add values to the `anthropic-beta` header beyond the provider's `betas`.

Suppose the ID belongs to one of the organization's workspaces, and the organization has four destinations:

| Destination | Workspace setting | Returned? |
|---|---|---|
| A | `workspaces.type` is `all` | Yes |
| B | `include` list has the workspace | Yes |
| C | `exclude` list doesn't have the workspace | Yes |
| D | `exclude` list has the workspace | No |

Disabling B would not change the table, because enabled and disabled destinations can both match. With several IDs in the list, covering any one of them is enough. The limit is 100 IDs, sent as `workspace_ids[]`.

Two inputs produce no matches. One is an empty list, `workspace_ids = []`, which matches nothing. The other is an ID that names none of the organization's workspaces. Such an ID matches no destination, and even A, whose type is `all`, is not returned for it.